**Admin API credentials and gaps in the `ant` CLI and SDKs**

`ANTHROPIC_API_KEY` and `ANTHROPIC_AUTH_TOKEN` are the environment variables that the `ant` CLI and the SDKs read for Admin API calls. The first holds an Admin API key, and the second holds an OAuth token with `org:admin`.

```bash
export ANTHROPIC_API_KEY="<Admin API key>"
# or
export ANTHROPIC_AUTH_TOKEN="<org:admin OAuth token>"
```

At the August 26, 2026 release, coverage was not complete. Usage and cost reports stayed curl-only, as did the Claude Enterprise user-management and analytics endpoints.